**Why a prompt or agent hook blocks each matched skill command in Claude Code**

If each shell command matched by a hook gets blocked while a skill loads in Claude Code, the hook may be of type `prompt` or `agent`. Claude Code is unable to run those two types before injected commands and blocks the matched commands instead. An async hook has the opposite limit, since it cannot block at all. The suitable choice is a non-async `command`, `http`, or `mcp_tool` hook on `PreSkillShellCommand`, an event requiring v2.1.332 or later.